**Automatic API credit purchases and where to control them**

API credits that get topped up on their own when the balance gets low come from an optional feature of Claude Console called auto-reload. Claude Code doesn't manage this feature; its status is reviewed and changed under Billing settings in the Console account. It affects Claude Code usage by a Pro, Max, or Ultra subscriber only in the case where that person opted to continue with API credits.